"I tagged that chat before I typed a word," says a scout at an esports league, yet some of his Claude spend shows up without a tournament code. The developer behind the league's budget tool wants to know whether the scout is mistaken.

He may well be right. In the Usage and Cost Analytics API (beta, header `analytics-usage-cost-2026-08-24`), usage from a tagged chat or session can still be reported with a `null` `tags.claude_apps` value in three ways:

* The app didn't send the tag along with some of the usage.
* The chat included a claude.ai Research run, and part of each run's cost has no value even when the chat has a tag.
* The usage happened in a project with no value for the tag, even if the chat or session had a value before moving there.

Such rows are expected.